Anthony DelPizzo, Director of Product Marketing at Triple Whale, described what the company's Claude-powered agents offer brands: "Our AI agents automatically identify trends and opportunities in the data that brands couldn't find manually. This gives even small teams with limited resources the ability to make data-backed decisions that previously required teams of dedicated analytics specialists." The statement appears in Anthropic's case study of Triple Whale.